A data scientist at an insurance company calls Claude through Amazon Bedrock from Python. To judge how large a prompt is before sending it, she divides its character count by a number she guessed, and she would like a real count from the client she already uses.

Version 2.22.0 of the Anthropic Python SDK, released on 2026-12-16, added support for token counting on the Bedrock client. Upgrading to that release lets her replace the home-made estimate with token counting on the same Bedrock client.

That release carried a second Bedrock change. It added IAM user and root user caller types for Amazon Bedrock. A teammate whose code sorts callers by type should add those two cases when the project moves to 2.22.0.